**`confirm` (browser toolset, Anthropic Python SDK)**

`confirm` is an option of `browser_toolset_20260801`, used through `client.beta.messages`. It is a `(context) -> bool` callback that the SDK asks before every browser call; left unset, nothing is asked. Only a return value of `True` approves the call, and any other answer refuses it. Raise `ToolError` when you want to word the refusal yourself. Since it is asked about every member (each tool of the toolset), it has to return `True` for the members you don't gate.

```py
def confirm(context: BetaConfirmContext) -> bool:
    if context.member == "javascript_exec":
        raise ToolError("Running scripts is not allowed.")
    return True
```